**Q: I'm writing my first Claude Code hook. How does my script actually talk to Claude Code? Do I need a library?**

A hook script uses four ordinary process channels: stdin, stdout, stderr and the exit code. A hook is a user-defined shell command that Claude Code runs at a specific point in its lifecycle, called an event.

When the event fires, Claude Code sends the data for that event to your script's stdin as JSON. Your script reads the JSON and does whatever work you wrote it for. To tell Claude Code what should happen next, it writes to stdout or stderr and exits with a specific code. For example, a script can print a reason to stderr and exit 2 to block an action on events that can be blocked.